**How to prepare for the end-customer ZDR eligibility check on Claude Platform**

A platform that wants to offer zero data retention (ZDR) to its own customers, called end customers, first checks which ones are eligible. The check applies to certain models only. Gather these five things before you start.

1. **Legacy ZDR, if you separate traffic by workspace.** This prerequisite is conditional on workspaces being how you keep eligible traffic apart from other traffic.
2. **Accepted terms.** Anthropic's eligibility list becomes available only after your company accepts the Platform Zero Data Retention terms. An admin of the organization that creates your user profiles accepts them under **Programs** in the Verification Portal. Read the guidance on separating eligible traffic first, because accepting too early can give ZDR to end customers who aren't eligible.
3. **Your end-customer list.** For each company, include its legal name and primary domain.
4. **User profiles.** Every end customer that you mark as eligible needs one.
5. **Credentials.** Use CLI sign-in on your own machine. A workload uses a Workload Identity Federation token with the `workspace:developer` scope. Either way, the credential needs the developer role or higher.

Claude Code can write the code for the check. Run `claude update`, then run this prompt in the repository that builds your requests:

```text
/claude-api customer-zdr-eligibility
```

Keep end-customer names and the eligibility list out of the session: don't paste either into Claude Code. The prompt also doesn't work through a cloud platform or a Claude apps gateway, or with telemetry off.